**Q: Someone sent me the name of their Claude Code plugin marketplace. I'm new to this. What do I type to get their plugins?**

There are two steps. A marketplace is a curated collection of Claude Code plugins, and you add it first by running this command, replacing the placeholder with the user or organization and the repository name:

```
/plugin marketplace add user-or-org/repo-name
```

Next, open the `/plugin` menu to browse the plugins and install the ones you want. As a real example, the command `/plugin marketplace add anthropics/claude-code` appears in Anthropic's October 9, 2025 announcement of Claude Code plugins and follows the same pattern.